**A person's negative verdict leaves no attestation object**

Someone marks a security control as not met, and the Security posture response of the Claude Compliance API still shows `"attestation": null` for it. The verdict does reach the result while it is in effect. A manual control, or an automatic one with a passing check, drops to `status` `failed` with `rating` `failed`, while an automatic control that was failing anyway keeps the check's own `status` and its `failed` rating. This hidden verdict is the attestation value Failed, `control_failed`, which the endpoint omits on every kind of control.